**My request rate on the Claude Messages API is far below our requests-per-minute number, so a 429 shouldn't be possible. What else could I be tripping?**

Request count is only one of three measures. For each model class, the Messages API limits requests per minute (RPM), input tokens per minute (ITPM), and output tokens per minute (OTPM). Exceeding any single one is enough to get a 429 error, even when the other two have plenty of room. A handful of very long uncached prompts can use up ITPM, and lengthy generated answers can use up OTPM. Read the error itself, because the 429 describes which rate limit you exceeded. A sharp increase in usage can also cause a 429 through a separate ramp limit.